A microbiologist has sketched a few project ideas but can't tell whether they have already been done or whether the field is crowded. He also admits that none of them quite grips him yet.

Both concerns are covered in Phase 2 (Ideation) of the complete workflow in the scientific-problem-selection skill of Anthropic's Bio-Research plugin. The phase includes Literature Integration Point 1, the first of the workflow's scheduled literature searches. It searches PubMed for precedents and adjacent work, assesses the generality of the problem, identifies methodological advances and determines the competition level.

The phase then closes with a checkpoint: "Do you have a clear, specific idea that excites you?" If the answer is no, as it is for him, the instruction is to iterate on intuition pumps, the idea-generating step of Skill 1 that the phase works through earlier.